Months ago, a laundromat chain's machine-status notifier adopted Microsoft's Azure Identity client library. Now that it needs Claude to phrase customer alerts, a teammate has opened a pull request with a hand-built POST to Microsoft Entra's token endpoint from the Azure Kubernetes Service (AKS) pod.

That request duplicates work the library already does. On the Entra Workload Identity path, a workload that uses Azure Identity can ask `DefaultAzureCredential` for a token with the scope `api://<APP_ID>/.default`, where `<APP_ID>` is the client ID of the app registration representing the Claude API audience. The library performs the Entra exchange using the variables that the hand-built version would read: `AZURE_FEDERATED_TOKEN_FILE`, `AZURE_CLIENT_ID` and `AZURE_TENANT_ID`.

The resulting Entra token is supplied to the Anthropic SDK's `identity_token_provider` option (the Python name; TypeScript uses `identityTokenProvider`). From there the SDK exchanges it at `POST /v1/oauth/token` and refreshes the Anthropic access token.